**Decision guide: is this research tool worth building?**

The Optimization Function Selection skill in Anthropic's bio-research plugin (repository anthropics/knowledge-work-plugins) starts from a claim it calls "The Fundamental Truth." Every new technology defaults to non-use, just as every new discovery defaults to irrelevance and every company defaults to death. Scientists have to work actively against those defaults by picking the right metrics and doing well on at least one axis. For a tool, the skill's Technology Development framework supplies two axes: breadth of use and criticality for the application.

**Ask the framework's key questions first.**
- How many labs would adopt this?
- For what fraction of experiments is it the enabling technology?
- What becomes possible that wasn't before?
- How hard is it to implement?

**Then find the case that matches your tool.**

*Many people will use it, but it is seldom the decisive tool.* A high score on one axis is sufficient. The skill's example is BLAST, which is used in countless projects and has enormous cumulative impact even though it is rarely the critical tool.

*Few people will use it, but nothing else does the job.* This also qualifies. Cryo-electron tomography is too complicated for broad adoption, yet it produces data that cannot be obtained any other way. In the skill's words, "When you need it, nothing else works."

*It will be both widely used and critical.* The skill calls this category game-changing. It includes the famous cases GFP, CRISPR and AlphaFold, along with lentiviral delivery, cell sorting and massively parallel sequencing.

*It will be neither.* The skill's "Critical Rule" applies here: "A tool that won't be widely used AND isn't critical for an application probably isn't worth building."